`claude-runner-direct-api` is the NetworkPolicy that reopens direct Anthropic API access for Claude Code self-hosted runners on Kubernetes that otherwise reach only the self-hosted Agent Proxy (public beta). It is a copy of the `ipBlock` form of `claude-runner-egress` with four values changed:

* `name`: `claude-runner-direct-api`
* `podSelector`: `direct-api: "true"` as the only `matchLabels` entry
* `cidr`: the Anthropic API's IPv4 inbound range
* `port` under `egress`: `443`

Only runners that need it get the `direct-api: "true"` label and an `api.anthropic.com` entry in `hostAliases`, and they keep `egress: agent-proxy`. While access is open, sessions can reach the Anthropic API directly too.